**Q: Our solution pins the Anthropic C# SDK at an old version. How far do we need to bump it to use the Files API, and which beta flag goes on the calls?**

Move to SDK 12.41.0 or later, and send no beta flag at all. The Files API, which stores uploaded files so that messages can reference them by ID, is out of beta. From 12.41.0 on, you reach it through `client.Files` on an `AnthropicClient`, with its types in the `Anthropic.Models.Files` namespace.

Search the codebase for `files-api-2025-04-14` during the upgrade. That string is the old beta header, and older code should move off it. The header also changes one response detail: requests that send it get a file's expiry field back only when an expiry is set, while `client.Files` without the header gives `ExpiresAt` as `null` for a file with no expiry.